**I assumed MCP working group meetings were invite-only for maintainers. Can a regular developer like me sit in?**

They aren't invite-only. Protocol work on the Model Context Protocol (MCP) is organized in working groups and interest groups, and anyone may come to their meetings. The schedule is published at meet.modelcontextprotocol.io.

You need neither an invitation nor a role in the project to attend, and the same goes for speaking once you are there. Commenting on a pull request and opening an issue are open to everyone on the same terms. Before you attend a meeting, check the calendar and read the project's Antitrust Policy.